Two prototypes of a genealogy research helper sit side by side, both on the Claude API: one uses the Messages API, the other Claude Managed Agents. Each has a fast model checking its plan with a stronger one, and the team asks whether either choice narrows the models available.

Neither does. The advisor, a model that the working executor model consults mid-task, is in beta on the Claude API for both products with an identical list:

- Claude Fable 5.2, 5.1 and 5
- Claude Mythos 5.2, 5.1, 5 and Claude Mythos Preview
- Claude Opus 5.6, 5.5, 5, 4.8, 4.7 and 4.6
- Claude Sonnet 5.6, 5.5, 5 and 4.6
- Claude Haiku 5.5 and 4.5

Appearing here doesn't make any two models a valid pair. Generally, the advisor must be at least as capable as both the executor and Claude Sonnet 4.6.